Pasting text output and screenshots into Claude and asking it to design a new feature did not produce good results, according to the Anthropic designer who tried it as his first attempt. He had treated the problem as a text problem, mirroring the text-based terminal where Claude Code runs. Roughly a month of side-project effort followed, spent hunting for ways to make Claude's designs better. The designer was Nate Parrott, who went on to build Claude Design.